To open a Linked billing app (Claude Platform OAuth, beta) to customers, you publish it from its Claude Console page, which is blocked while any tab has unsaved changes. A dialog box can then present three things. Domain proof means adding the supplied DNS TXT record, clicking **Check**, waiting for **Proven**, and clicking **Continue**. Connector choice appears under **Include your connectors**. A checkbox covers what the dialog calls the Linked Billing Terms, formally the Linked Billing Beta Terms. The button that opens this dialog and the button that completes it are both named **Submit for review**.